A team calling Claude through bedrock-runtime on Amazon Bedrock can measure a prompt in advance with Amazon Bedrock's `CountTokens` API. The same capability is stable on Amazon Bedrock, on Google managed and Anthropic managed Claude Models on Google Cloud, on Microsoft Foundry, on Claude Platform on AWS and on the Claude API. Support across all active models is stated for the Claude API specifically. The feature behind all of this is token counting.